**Q: Does `UnsubscribeAll()` in the Zoom plugin's Windows video example cover my own preview too? I believe it does, but I want to be sure.**

Yes, and it handles the self video first. In this Zoom Video SDK example from anthropics/knowledge-work-plugins, `VideoCanvasManager::UnsubscribeAll()` checks that both the self canvas and the self window exist, unsubscribes, destroys the window, and resets both pointers to `nullptr`. Remote users come next, in two passes. The first loop calls `unSubscribeWithView` for every remote canvas that has a matching window. The second loop destroys all remote windows. Finally, the method clears `m_userCanvases` and `m_userWindows`, the maps that link users to their canvases and windows.

```cpp
if (m_selfCanvas && m_selfVideoWindow) {
    m_selfCanvas->unSubscribeWithView(m_selfVideoWindow);
    DestroyVideoWindow(m_selfVideoWindow);
    m_selfVideoWindow = nullptr;
    m_selfCanvas = nullptr;
}
```